David-Alexandre Jost, Chief Technology and Innovations Officer of the Epilepsy Foundation, summed up his approach to AI in one sentence during a Q&A with Anthropic: "Ground it in what you can stand behind, and keep humans in the loop." Anthropic had asked which principle he keeps returning to across grant writing, analysis and everything else he is rolling out. The Foundation is a US nonprofit serving people with epilepsy, and it uses Claude both in its public assistant, Sage, and in the work of its own teams.